**Q: Knock plugin for Claude: how many skills, and what are they called?**

Seven. The Knock plugin in the Claude plugin marketplace includes these skills:

- knock-cli, for working with the Knock CLI
- knock-in-app-ui, for implementing Knock in-app UI in a web app
- knock-lifecycle-opportunities, for finding lifecycle messaging opportunities in a product codebase
- knock-migrate-to-knock, for mapping existing messaging infrastructure to Knock
- knock-notification-best-practices, for designing, writing and implementing notification systems
- knock-product-messaging-strategy, for designing a cross-channel product messaging system
- knock-setup, for connecting Knock to your coding agent and building notification workflows

The plugin also has an MCP connection named Knock, which connects to mcp.knock.app.